**Q: I pulled `claude_artifact_commented` events expecting to read the comments on our published Claude artifacts. Where's the text?**

The text is not in the record. It is stored with the artifact itself, and the Compliance API activity feed (`GET /v1/compliance/activities`) leaves it out.

The type is also broader than its name suggests. `claude_artifact_commented` covers three kinds of comment activity on a published artifact: a comment was added, a thread's resolved state was changed, or a thread was deleted. The actor is the user who performed that action, so an event does not always mean that someone wrote a new comment. Reading comments is tracked separately: when an artifact's comments are viewed, the feed records `claude_artifact_comments_viewed`.